In-house counsel at a logistics group is reviewing a plan for one subsidiary to contribute code to the Anthropic SDK for Rust. She needs to know who exactly the contributing party is when a parent and sister companies exist. Section 1 of the project's Individual Contributor License Agreement v2.2 defines "You" (or "Your") as the copyright owner, or the legal entity authorized by the copyright owner, that is making the Agreement with Anthropic, PBC. For legal entities the definition widens. The entity making a Contribution and all other entities that control it, are controlled by it, or are under common control with it are considered a single Contributor. If the parent controls the subsidiary and its sister companies, the agreement treats them all as one Contributor.